**New to MCP here. What are "authorization extensions," and why would I need one if MCP already has auth?**

MCP authorization extensions are supplementary mechanisms that give the Model Context Protocol (MCP) authorization capabilities the core specification doesn't include. They exist for specific real-world situations in which the standard OAuth 2.0 authorization code flow isn't the right fit.

The core specification's OAuth 2.0 framework assumes a user who interactively grants a client permission. When your deployment has no human to approve access, or when a company wants its central identity provider to control access, an extension covers the difference. The official ones are kept in the modelcontextprotocol/ext-auth repository. If a person simply approves your client's access interactively, you don't need an extension.